**Q: I'm trying to re-add coworkers to our Claude organization after fixing a OneLogin email mismatch, and I get "Invite domain not allowed." Did I break the mapping again?**

That message points somewhere else: your organization's domain may not be verified in Claude. The remedy is to contact Anthropic Support. Include the organization's domain, the affected person's email and screenshots of your attribute mappings. The error is a known issue when re-adding people during cleanup of a mismatch between SCIM provisioning and single sign-on emails, which occurs on Enterprise plans and Console organizations that use SCIM provisioning.